`usage.completion_tokens_details`, `usage.prompt_tokens_details`, `choices[].message.refusal`, `choices[].message.audio`, `logprobs`, `service_tier` and `system_fingerprint` are the seven response fields with the status "always empty" in Anthropic's OpenAI SDK compatibility layer. The layer lets an official OpenAI SDK call the Claude API for testing and comparison. Two of the seven belong to the `usage` object, two belong to the message inside each choice, and the other three are `logprobs`, `service_tier` and `system_fingerprint`. None of them ever supplies data to the calling code.